Claude Tag, Anthropic's product for adding Claude to a Slack channel, lets users steer Claude's response behavior in plain language. Anthropic's examples from August 13, 2026 are "Never respond here unless someone tags you" and "Feel free to jump in on anything about the deploy pipeline." There is also a switch: any member can turn "Respond automatically" off, and Claude then speaks in the channel only when someone tags it.